**Permitted route targets in a Claude Enterprise MCP tunnel**

Routes in a Claude Enterprise MCP tunnel, the entries that map a name to an internal host and port, should target only two kinds of server. The first is an MCP server that requires OAuth. The second is that server's OAuth authorization server, if sign-in needs it. The authorization server needs a route when it sits inside your network or when its source-IP allowlist blocks Anthropic.